**What `"display": "summarized"` returns on Claude Opus 5.6**

The `"summarized"` display value asks Claude Opus 5.6 for two kinds of summary at once. It covers the progress updates, which are texts between tool calls longer than a sentence or two, and it covers the model's reasoning. The two kinds arrive mixed together. This Python dictionary is the value for `thinking` in a Messages API request:

```python
thinking = {
    "type": "adaptive",
    "display": "summarized",
}
```